**Q: I'm pretty new to this. I ran `/web-setup` in Claude Code and got a warning that my GitHub CLI token is missing a "workflow" scope. Does that actually matter?**

It can matter, depending on how big your repository is. A scope is a permission attached to the token, and `workflow` is the name of the one your token lacks. Claude Code 2.1.248 (August 27, 2026) added this warning to `/web-setup` for the case where the GitHub CLI token doesn't have the `workflow` scope. The reason was that pushes to very large repositories can be rejected without it.

If you work in a very large repository, take the warning seriously and use a GitHub CLI token that includes the `workflow` scope.